Liam was asked to "hook Claude up to our GitHub" at a fintech startup that hosts its own GitHub instance. He is an ordinary member of the company's Claude organization, and before blocking out time he wants to know whether he is even the right person for the job.

Connecting GitHub Enterprise Server (GHES) to Claude Code, which is available for Team and Enterprise plans, takes two separate kinds of access:

- the Owner or Primary Owner role in the Claude organization
- permission to create GitHub Apps on the GHES instance

Both are needed because the setup starts in Claude's **Organization settings > Git providers** and then creates a GitHub App on the GHES instance. Liam lacks the Claude role, so the task belongs with an Owner or Primary Owner who can also create GitHub Apps there. The connection is made once.